# Design note: paused and stopped in PR Steward comments

When PR Steward, a Claude Code feature for GitHub pull requests, quits working on a pull request, the wording of its comment indicates how to bring it back.

## Paused

After a pause, ordinary activity resumes the work once the cause is fixed. `PR Steward is paused on this pull request: this repository has reached its monthly spend limit` needs an Owner to raise the limit, or the arrival of the first of the month (UTC), followed by a push or a comment. If that same limit blocked PR Steward before it ever started, comment `@claude steward` instead. The general `PR Steward is paused on this pull request` means that usage credits ran out or billing setup is unfinished. An Owner adds credits, raises the spend limit or finishes billing setup as described, and the next push or comment picks things up.

## Stopped watching

These four stops each need a deliberate restart:

| Reason for the stop | Way forward |
| :- | :- |
| `this session's spend reached the repository's PR Steward budget`, the repository's spend cap | Finish yourself, or add the `claude-pr-steward-watching` label again for a new session |
| Several requests to the model were declined, and PR Steward stopped so it wouldn't keep sending them | Finish yourself, or restart if the comment says how. The new session is billed as usual and can also stop |
| `your organization's PR Steward settings no longer cover it`, because PR Steward was turned off or the repository or author was removed | An Owner or Claude Ship admin restores the settings. Then add the label or comment `@claude steward` |
| No person commented or reviewed, and nobody else pushed, for the stated number of days | Add the label or comment `@claude steward` |